How much product a very small team can build and maintain was one of the things that changed at Base44, the platform that turns natural language into apps. Anthropic's case study reports that the team covered a much broader surface area of features, fixes and iterations than would have been feasible at that stage otherwise, and it attributes this to Claude.